**`client.beta.files.download` for Claude Managed Agents outputs**

`client.beta.files.download` in the Anthropic Python SDK takes a file ID and returns content whose `read()` method yields the bytes. For a file produced by a Claude Managed Agents session, the ID comes from the session-scoped list of the beta Files API, where the entry is selected by `filename`. `Path.write_bytes` then stores it locally. Only files the agent wrote to `/mnt/session/outputs/` are persisted this way.

```python
from pathlib import Path

outputs = client.beta.files.list(scope_id=session.id, betas=["managed-agents-2026-04-01"])
report = next((f for f in outputs.data if f.filename == "report.html"), None)
content = client.beta.files.download(report.id)
Path("report.html").write_bytes(content.read())
```